**Confirm** is the last click in attaching a customer-managed encryption key (CMEK) to a Claude Platform workspace, and the result is irreversible. To get there, select the workspace from the dropdown menu at the top of the Claude Console's Data retention page, pick the key under **Encryption key**, click **Save**, and select the checkbox stating that you have read the CMEK documentation. Afterward you can't remove the key from that workspace or replace it. Should the key be deleted, Anthropic can't recover the data it protects.